A restaurant franchisor's portal lets counsel ask which of 300 contracts have a change-of-control clause, and the answer box keeps rendering empty because it loads too soon. Claude Managed Agents (beta) handles such a question with a workflow run, the execution of a program the agent writes to run many agents. For this example, the session's event stream goes in this order:

1. `workflow_run.created` names the run and lists its phases, followed by `workflow_run.status_running`.
2. Phase events mark each phase, and every new thread sends `session.thread_created` with the run's `workflow_run_id`.
3. `workflow_run.status_ended` arrives with `result: {"type": "completed"}`.
4. The agent answers, "41 of the 300 contracts have one," and `session.status_idle` arrives with `end_turn`.

The portal was loading at step 3. The answer comes after the run ends, so it should wait for step 4.